**Does auto mode's classifier rebuild its cache each time I resume a Claude Code session?**

*I quit and resume sessions all day. I figured a new process means the classifier starts cold.*

Not necessarily, as of Claude Code 2.1.281 (September 23, 2026). That release improved auto mode for sessions resumed in a new process. The permission classifier, which reviews actions in auto mode, could reuse its earlier prompt cache instead of rewriting it.

The improvement concerned the classifier's own prompt cache, and the case it addressed was resuming a session in a new process. It made reuse possible; it was not a promise of reuse on every resume. To see whether your install includes the change, run `claude --version` and look for 2.1.281 or later.